**Q: Is everything clients wrote after the backup gone for good once I restore self-hosted Claude Managed Agents? And how do I spot broken Files API files?**

Those writes still exist. The database whose name ends in `_upgraded` holds what clients wrote after the backup, and you drop it once you no longer need that data.

If you use the Files API, this command lists the files whose contents are gone (the new release archive's documentation shows how to run it):

```
cma-server files audit
```

One more closing task concerns scheduled deployments that you paused. Ask the people who created them to unpause the ones that they still want.